On a shared Linux workstation, the system temp partition is tiny while `/data` has plenty of room. Jonas wants Claude Code's scratch files on the large disk. He added a line to his repository's project settings, and nothing moved.

The variable for this is `CLAUDE_CODE_TMPDIR`, which overrides the directory Claude Code uses for internal temp files. It is ignored in project and local settings, which explains the failed attempt. It has to be set in the shell, user settings, or managed settings. Jonas moves it to `~/.claude/settings.json`, using an absolute path because no shell expands these values:

```json
{
  "env": {
    "CLAUDE_CODE_TMPDIR": "/data/jonas/tmp"
  }
}
```

Claude Code appends `/claude-{uid}/` to the path on Unix, or `/claude/` on Windows. With no override, the default is `/tmp` on macOS and `os.tmpdir()` on Linux and Windows.